The `claude` command starts the Claude Code CLI in a project. Change into the project directory first, replacing `your-project` with the path to a directory on your machine:

```bash
cd your-project
claude
```

On first use, Claude Code prompts you to log in. It skips the login prompt if the `ANTHROPIC_API_KEY` environment variable is set and you approve the key when Claude Code asks whether to use it.